**Change plan: moving a tunneled connector to split metadata and retesting it (Claude Enterprise)**

*Background.* Our MCP server is reached through an MCP tunnel, and its OAuth authorization server is private. The connector has used **Tunnel OAuth configuration**, a connector setting that holds the endpoint URLs. We're switching to split metadata, where the two OAuth metadata documents are edited to send Claude to tunnel hostnames. After those edits, clients on our own network that read the documents can't sign in. We have no such clients.

*Switch.* With the documents edited, an Owner removes the connector and adds it again with **Tunnel OAuth configuration** off. Members have to connect again afterward.

*Retest.*

1. Pick a suitable device. Our authorization endpoint, `https://sso.example.corp/authorize`, is on the corporate network, and the browser calls it during sign-in, so the tester's laptop must be on that network. A public endpoint would also be acceptable, provided that the device can reach it.
2. In claude.ai, the tester opens their own connector settings and connects the connector. The method change doesn't alter this step, because both methods are verified the same way.
3. The tester signs in and approves access.

*If the connector doesn't show as connected.* Note what happened, and look up that symptom in the sign-in troubleshooting entries for Claude Enterprise MCP tunnels.

*Reference material to keep open.* Two topics answer different questions. The tunnel's configuration reference covers proxy settings and chart values. The network requirements cover hostnames, ports, and forward proxy settings.